The Claude Desktop app, which Claude Cowork requires for work on local files, desktop applications, or the browser, can be deployed to an organization in two ways. An administrator can push the installer through a mobile device management (MDM) tool, or users can be allowed to install it themselves. Windows deployments should use the MSIX installer and not the .exe.